`.filter-group` is the class that wraps a filter's label and control in the build-dashboard skill of Anthropic's Data Analyst plugin, and its styles suit a dark background. Labels are white at 0.7 opacity. Dropdowns and date inputs have a faint white fill and border with `--text-on-dark` text. The options inside a dropdown take the dark `--bg-header` background.

```css
.filter-group label {
    color: rgba(255, 255, 255, 0.7);
}

.filter-group select,
.filter-group input[type="date"] {
    border: 1px solid rgba(255, 255, 255, 0.2);
    background: rgba(255, 255, 255, 0.1);
    color: var(--text-on-dark);
}

.filter-group select option {
    background: var(--bg-header);
}
```